Suppose a CI job, server or cluster must call Claude, and its environment has an identity provider that issues signed tokens describing the workload. Such code can call the Claude API as a non-human, named identity in the organization, which is called a service account, with reach limited to a single workspace. The Claude Console authentication method that provides this is Workload Identity Federation.